**How long do we have to keep study records, according to the clinical-trial-protocol skill? I keep hearing both "2 years" and "decades".**

Both figures appear in the skill from anthropics/life-sciences. It states that ICH-GCP, the good clinical practice guideline, requires a minimum of 2 years after the last approval of a marketing application, or longer per local regulations. For devices, it cites 21 CFR 812.140: 2 years after the investigation is terminated or concluded. For drugs, it cites 21 CFR 312.62: 2 years after the marketing application is approved or 2 years after the IND (investigational new drug application) is closed. The longer figure comes from the sponsor, who specifies the exact retention period, which the skill says is typically 15-25 years.